**Four plus one: options outside Opus, Fable, and Mythos**

Five models remain once the Opus, Fable, and Mythos families are set aside on Claude Models on Google Cloud (Google managed) or Microsoft Foundry (hosted on Anthropic), and each can choose per request whether to think, the behavior known as adaptive thinking. They are reached with the Messages API. Four are Sonnet versions (Claude Sonnet 4.6, Claude Sonnet 5, Claude Sonnet 5.5, Claude Sonnet 5.6), and the fifth is Claude Haiku 5.5.